**Which value wins when a Claude Desktop 3P user belongs to several groups**

A user in two groups can have two policies that disagree about the same setting. For most settings, the value comes from whichever of those policies sits highest in the list and actually sets it; a policy that leaves the setting alone is skipped. With no policy setting it, the user keeps the organization-wide value. This is the default rule for per-group permission policies in the Enterprise Admin Console. Exceptions include the connection, model settings, managed MCP servers and plugin marketplaces.